An online shop wants Claude to draft descriptions from product photos. Lena's code downloads each photo from the shop's public site, encodes it and sends it along, which is extra work for images already on the web.

With the Claude API, an image that has a public URL can be sent by that address, and the API fetches the image itself. In the image block's `source`, Lena sets `type` to `"url"` and supplies the address. In Python the block has this shape:

```python
{
    "type": "image",
    "source": {
        "type": "url",
        "url": "https://platform.claude.com/docs/images/vision-example.jpg",
    },
}
```

One condition matters for her catalogue: the URL must start with https://. If an old product record holds a link that begins with http://, the API returns a 400 error.